**Worked example: one shopper, two visits, one memory store**

This example follows the Claude Cookbook shopping assistant (April 24, 2026), built on Claude Managed Agents with the Python SDK and defaulting to the model `claude-sonnet-4-6`. It uses a memory store, a public-beta container of text files that persists between sessions; the API may change before general availability.

*Visit one.* The customer asked for a jacket and mentioned size medium, vegan leather only, a budget usually under $200 and a love of earth tones. The store was still empty. The agent looked with its bash tool, came up with nothing, and saved all four preferences with its write tool. Claude picked the filename and layout itself: a Markdown file, typically something like `/preferences.md`, with headings for Sizes, Style, Budget, Materials, Favorite Brands and Other Notes.

*Visit two.* The application opened a brand new session and passed the same resource dictionary it had used the first time:

```python
memory_resource = {
    "type": "memory_store",
    "memory_store_id": store.id,
    "access": "read_write",
    "instructions": (
        "This customer's personal preferences: sizes, style, budget, and "
        "materials to avoid. Check it at the start of every conversation "
        "and update it whenever you learn something new."
    ),
}

session_two = client.beta.sessions.create(
    agent={"type": "agent", "id": agent.id, "version": agent.version},
    environment_id=environment.id,
    resources=[memory_resource],  # same store, new session
)
```

The customer wrote only, "Hey, I'm back! I need a bag for work. Any recommendations?" Before suggesting anything, the agent listed the memory directory and read `preferences.md`. Its reply restated earth tones, the under-$200 budget and the vegan-leather-only rule, none of which appeared in the new message.